Tomasz, an operations analyst, has refined a prompt for classifying maintenance tickets, but a teammate wrote the code that sends it. He has never made the request himself or looked at what comes back. Now he wants to learn how to score the prompt and is unsure where to begin.

His goal points to the Claude Academy course "Introduction to Evals", which teaches how to build an eval, a test on your own cases that gives you a number to decide from. The course has a prerequisite, though: take Claude Platform 101 first, unless you can already call the Messages API and read the response. Tomasz can do neither yet, so Claude Platform 101 comes first for him. His teammate, who can already make the call and read the result, may go straight to "Introduction to Evals".